Priya maintains a billing service and types `@invoice` in Claude Code to point Claude at a file she edited an hour ago. Nothing comes up. She asks Claude to look for a function name, and that search comes back empty too, although the file is sitting in her repository.

When `@file` mentions or the Search tool in Claude Code fail to find files, the suspect is `ripgrep`. Claude Code ships with its own bundled `ripgrep` binary, and that binary may not run on every system. Priya's remedy is to install the `ripgrep` package for her platform and tell Claude Code to use that copy by setting `USE_BUILTIN_RIPGREP` to `0`, either in her shell environment or in the `env` block of `settings.json`.